The compaction block returned during keep-tail compaction (Claude API, beta header `compact-2026-09-04`) goes first in the `messages` of the next request. The recent turns that were held out of the summary come second, and the new `user` message comes last. Those held-out turns are resent precisely as the history stores them, and any thinking blocks they contain stay in. On a model with preserved thinking, that thinking remains valid only while the conditions for kept thinking hold.